**We let team leads manage credentials for Claude in their own Slack channels. If one gets deleted, can I tell whether a lead or an Owner did it? Does the log expose the key itself?**

You can tell them apart, and the key stays out of it. Your organization's audit log, which you read through the Compliance API, records each credential that a Claude Tag channel manager (the role for people assigned to configure a channel) creates, updates, rotates, or deletes. Every record gives the Slack workspace and channel the credential was for, along with the roles that granted the permission. Those roles are what distinguish a channel manager's change from an Owner's. Secrets are never included in the log.